**Adding tracing to an app that calls Claude**

Sofia, a reliability engineer, wants traces from her company's Claude API service. She also wonders whether her deployment pipeline's machine credentials can manage where that telemetry is sent.

The `/claude-api` skill in Claude Code fits both questions. Claude Code 2.1.309 (October 22, 2026) updated the skill to reflect that service account keys and Workload Identity Federation tokens can now manage OpenTelemetry destinations. The same release improved the skill so that, when asked to add OpenTelemetry, it offers API tracing alongside SDK tracing. Sofia invokes `/claude-api` and asks it to add OpenTelemetry to her service, and both tracing options are put in front of her. For the pipeline, either a service account key or a Workload Identity Federation token can manage the destinations.